**Why can't Claude upload files, run scripts, or look at logs in the browser until I opt in?**

The browser use tool (`browser_toolset_20260801`) ships with four members off, for two sets of reasons. `javascript_exec` and `file_upload` are disabled because they widen what a manipulated page could make Claude do. `read_console` and `read_network` are disabled because some browser automation stacks can't supply those logs, and because the logs let more page-controlled content reach Claude.

Turn one on only when two conditions hold: your executor (the code that runs Claude's browser calls) implements it, and the task needs it. Each is enabled by name in `configs`:

```json
{
  "type": "browser_toolset_20260801",
  "configs": { "file_upload": { "enabled": true } }
}
```